For a web app meant to run inside the Zoom client, whether in a meeting, a webinar, the main client or Zoom Phone, the partner-built Zoom plugin in Anthropic's knowledge-work-plugins GitHub repository recommends a two-step path. The preferred starting point is `choose-zoom-approach`. Questions about the Layers API, Collaborate Mode, in-client OAuth or runtime constraints then go to a background reference skill whose frontmatter reads `user-invocable: false`. That reference skill is named `zoom-apps-sdk`.